**Encryption keys** is the Claude Console section for customer-managed encryption keys (CMEK). To reach it, open the Data retention page and select **Organization** from the dropdown menu at the top. Two conditions can keep it hidden even then: the user's role doesn't include the section, or CMEK isn't turned on for the organization. Turning CMEK on is done by the organization's Anthropic account team.